# Two Levels of State in a Message Batch (Claude API, Rust SDK)

State in the Message Batches API exists at two levels, and the Anthropic Rust SDK exposes them through different calls. One level describes the batch, meaning the whole group of requests submitted together. The other describes what happened to each request within it.

## The batch level

Given `let batches = client.messages().batches();`, two methods return the Message Batch object: `batches.create`, which submits the requests, and `batches.retrieve`, which fetches the object again by id. The object carries fields such as `id` and `processing_status`. Since both calls hand back the same kind of object, a single mutable variable can hold the newest copy:

```rust
let mut batch = batches.create(requests).await?;
while batch.processing_status != MessageBatchProcessingStatus::Ended {
    tokio::time::sleep(std::time::Duration::from_secs(60)).await;
    batch = batches.retrieve(&batch.id).await?;
}
```

The loop asks one question, whether the status equals `MessageBatchProcessingStatus::Ended`. Until it does, the program sleeps, here for 60 seconds, and overwrites `batch` with a fresh copy.

## The request level

Outputs for individual requests come from a third method, `batches.results`. They are consumed one line at a time, and `results.try_next().await?` yields `None` when there are no more:

```rust
let mut results = batches.results(&batch.id).await?;
while let Some(line) = results.try_next().await? {
    let id = line.custom_id;
    if let MessageBatchResult::Errored(result) = line.result {
        eprintln!("[{id}] {:?}", anthropic::ErrorEvent::from(&result.error).kind());
    }
}
```

This fragment reports only failures. An ended batch can contain failed requests, each appearing as `MessageBatchResult::Errored(result)`. Converting `&result.error` with `anthropic::ErrorEvent::from` and calling `.kind()` gives the kind of error, and `line.custom_id`, the identifier the caller attached to the request, says which request it belongs to.